**Output that a budget owner can use as is**

The finance director of a museum sends staffing discrepancies to the heads of curation, retail, and facilities. Her report has always been a single alphabetical list, so she cuts it into pieces and rebuilds a version for each manager.

She can skip that step by organizing the output for its readers. In her Claude Cowork headcount reconciliation prompt, she asks for results grouped by cost center, the accounting unit to which people and spending are assigned:

```
write the reconciliation by cost center to the close folder
```

Grouped this way, the reconciliation rolls up the way budget owners are accountable, which makes it ready to forward. Claude writes it to the working folder she gave it access to in the Claude desktop app.